**Am I right that the Viberate music data plugin for Claude has a separate search tool each for artists, festivals and tracks?**

That's correct. The Viberate music data plugin, which brings music industry data inside Claude, lists three search tools on its Claude marketplace page: `search_artists`, `search_festivals` and `search_tracks`. Each name points to one of the subjects that the plugin covers. These three are the only tools in its list whose names begin with `search_`. The same three subjects also have their own detail tools in the list, namely `get_artist_details`, `get_festival_details` and `get_track_details`.